A used-car marketplace rewrites sellers' rough descriptions with the Claude API. The worker that does it must prove its identity to Okta first, and the developer would rather not keep a string that both Okta and the worker have to know.

The typical choice for Workload Identity Federation with Okta is `private_key_jwt`. On the Okta service app she selects **Public key / Private key** as the client authentication method and registers the workload's public JWK (JSON Web Key). The worker then signs a client assertion with its private key, and no shared secret is stored. In Python, the token request's form data carries the assertion, built by her own helper function:

```python
data={
    "grant_type": "client_credentials",
    "scope": "anthropic.access",
    "client_assertion_type": "urn:ietf:params:oauth:client-assertion-type:jwt-bearer",
    "client_assertion": build_signed_client_assertion(),
}
```

A client secret is the alternative, provided the environment can store one securely.